# Architecture decision record: generating long translations with the Anthropic TypeScript SDK

**Context.** A service translates book chapters with `claude-opus-5-6`. Output can be long, so the team wants `max_tokens: 28000`, and the caller needs each chapter as one complete message. The Anthropic TypeScript SDK has a long-request check: a non-streaming Messages request with `max_tokens` above 21,333 is refused with an `AnthropicError` unless a `timeout` is set.

**Option A: lower `max_tokens` to 21,333 or less.** The check passes, but the team wants the higher limit. Rejected.

**Option B: set a `timeout`.** Any value disables the check, whether it is placed on the client or on one request. The underlying risk stays, however. A large `max_tokens` without streaming should be avoided, since some networks might close an idle connection after a period of time, and the request can then fail or time out without a response from Anthropic. This option is meant only for code that can't stream and can't reduce `max_tokens`. Rejected, because this service can stream.

**Option C: pass `stream: true`.** The code would read the stream events itself. The service has no use for individual events. Rejected.

**Option D: `client.messages.stream()` with `finalMessage()`.** Streaming is the recommended answer to the long-request error, and this helper yields the whole message. Accepted.

```typescript
async function translate(chapter: string) {
  const stream = client.messages.stream({
    max_tokens: 28000,
    messages: [{ role: "user", content: `Translate into Spanish:\n${chapter}` }],
    model: "claude-opus-5-6"
  });
  return await stream.finalMessage();
}
```

**Consequences.** The client is created without a `timeout`, which keeps the check active for any non-streaming call added later.